Access Transparency events, which document human access to covered content by Anthropic personnel, are recorded even while an organization's Compliance API is off. Reading them is possible only while the Compliance API is on. Turning it off therefore cuts off access to the events without halting their recording, and the Compliance API Activity Feed returns them once the API is turned back on.